Duplicate requests for the same inverter data appear on a solar installer's monitoring server, several minutes apart. The developer's check looks only at `return_code`, sees 0, and reports success.

Her assistant runs `claude-opus-5-6` with programmatic tool calling on the Claude API, so Claude's code invokes her tools from a code execution container (tool version `code_execution_20260120` or later). When a tool result takes longer than about 4 minutes, the failure is written to `stderr`. Anthropic's example shows an empty `stdout` and a `return_code` of 0:

```json
{
  "type": "code_execution_result",
  "stdout": "",
  "stderr": "TimeoutError: Calling tool ['query_database'] timed out (no response after 270s).",
  "return_code": 0,
  "content": []
}
```

This object is the `content` of a `code_execution_tool_result` block. Claude, on supported models including `claude-opus-5-6`, receives the error and typically retries the call, which fits the repeated requests. Her monitoring should read `stderr` too.